A network administrator wants the commands Claude runs during local Cowork tasks to stop reaching arbitrary internet hosts. She has been looking for a per-laptop setting to do it.

The control is in the organization's settings, and an Owner changes it. Cowork (local mode) in Claude Desktop runs shell commands in a virtual machine (VM) on the member's computer. To restrict that VM, the Owner goes to **Organization settings > Capabilities** and turns off the **Allow network egress** toggle under **Code execution**.

With the toggle off, the VM reaches only `anthropic.com` and `claude.com` hosts. It also reaches the organization's OpenTelemetry collector if Cowork monitoring, which sends events to that collector, is set up. The toggle affects code execution in chat too, and it doesn't limit web search or connectors.